Clock difference is one possible cause of failures in a Keycloak realm that accepts workload authorization grants from a self-hosted Claude Managed Agents deployment. The clocks on Keycloak and on the deployment's servers must be less than 30 seconds apart. The sign to watch for is a call that must work but whose session's deployment log shows an `answer` of `invalid_client` or `invalid_grant`. Those values don't prove a clock problem, but the clocks can be behind them.